**Rebuilding a token-plus-key setup now that the PHP constructor refuses both**

Before v1, a PHP client could send a token for a gateway and a key for the Claude API behind it simply by holding both. Anthropic PHP SDK v1, for API version `2026-10-21`, throws on that pair, so the key moves elsewhere. Hand the token to the constructor, as in `new Client(authToken: $token)`, and attach the key as `X-Api-Key` in a middleware that omits the `withoutHeader` call. Since the API expects a single credential per request, configure the gateway to strip its `Authorization` header before forwarding.